**Code review: server configuration in a Claude Code plugin**

A pull request adds an MCP server, a language (LSP) server, and a hook to `my-plugin`. These are the submitted files, in the order `.mcp.json`, `.lsp.json`, and a fragment of `hooks/hooks.json`:

```json
{"mcpServers": {"db": {"command": "node", "args": ["\"${CLAUDE_PLUGIN_ROOT}/server.js\""]}}}
```

```json
{"lspServers": {"gopls": {"command": "gopls", "args": ["serve"], "extensionToLanguage": {"go": "go"}}}}
```

```json
"matcher": "db"
```

**Quoting in `args`.** Drop the escaped quotes. Claude Code substitutes `${CLAUDE_PLUGIN_ROOT}` and the other path variables in `command`, `args`, and `env`, and each `args` element goes through as one argument.

**Shape of `.lsp.json`.** The file takes no wrapper object, so `gopls` belongs at the top level. Every extension must also start with a dot:

```json
{"gopls": {"command": "gopls", "args": ["serve"], "extensionToLanguage": {".go": "go"}}}
```

**Where `lspServers` belongs.** It is a key of the plugin manifest, `.claude-plugin/plugin.json`. There it accepts this same map inline, a path to a JSON file, or an array of those. Manifest servers are added to those in `.lsp.json`, and one with a matching name replaces the `.lsp.json` entry.

**Hook matcher.** A matcher on the server name alone never fires. Plugin MCP tools are named `mcp__plugin_<plugin>_<server>__<tool>`, so the `query` tool needs `mcp__plugin_my-plugin_db__query`. Permission rules use that name too.

**Audience.** The pull request description promises claude.ai support, but `db` is a local stdio server. It runs in Claude Code and in Cowork sessions on the user's machine in the Claude Desktop app, and not on claude.ai. Reaching claude.ai requires a remote server referenced by its `https://` URL, which claude.ai and Cowork offer as a connector.